In the assistant-ui × Claude Managed Agents quickstart, the `show_chart` tool is auto-answered. A custom tool can instead take its answer from a person: its card shows buttons, and assistant-ui's `addResult` turns the user's click into the `user.custom_tool_result` reply. The quickstart's CLAUDE.md proposes this as an extension to offer once the base app works, and calls it the `ask_user` human tool.